Before an infringement triage from /infringe or a cease-and-desist draft from /cd is concluded, it is run through the user's stated stance on how readily to assert their rights. That is how the cold-start-interview skill of the ip-legal plugin, in the GitHub repository anthropics/claude-for-legal, describes the role of the setting it collects in Part 4. The setting has three values (Aggressive, Measured and Conservative) and is called the enforcement posture.